**From a corpus to an answer by way of summaries**

Answering a question over a corpus with Claude can begin by writing a short summary of every document and checking that the whole set fits in the model's context window. A model then rates how relevant each summary is to the question. If desired, the top-K results, meaning the K highest-ranked ones, are reranked to refine and compress them, and the question is answered last. This five-step form of Retrieval-Augmented Generation appears in the Claude Cookbook's "Summarization with Claude" guide, dated August 7, 2024, as Summary Indexed Documents.